**Dynamic workflows came on after a cleanup update**

Dynamic workflows, one of the ways an agent hands work to other agents in Claude Managed Agents (beta), can become active after an update that looked as if it removed them. Nulling a setting inside the `multiagent` block restores its default, and with the `multiagent_20261001` type dynamic workflows are on unless disabled. If an agent shows this change, look in the update request for `workflows` set to `null` (`None` in Python).